Five sample exchanges share one prompt string in Anthropic's Python support chatbot example for the Claude API (Acme Insurance). Numbered tags separate them, running from `<example 1>` to `<example 5>`. Speaker labels tell the turns apart: customer lines start with `H:` and assistant lines with `A:`. An introductory sentence comes before the first tag. The constant containing all of this is `EXAMPLES`, shown here shortened to its opening line and second sample.

```python
EXAMPLES = """
Here are a few examples of how you can interact with customers:
...
<example 2>
H: Hi, what are your business hours?

A: Our business hours are Monday to Friday, 9 AM to 5 PM EST.
...
</example 2>
"""
```